**We run both Valuation Reviewer and GL Reconciler. When Valuation Reviewer flags some portfolio companies, how do they get passed across to the other agent?**

Through a handoff request. To feed flagged portcos (portfolio companies) from the Valuation Reviewer managed agent into GL Reconciler, emit a `handoff_request` for `gl-reconciler`. The script `scripts/orchestrate.py` in Anthropic's anthropics/financial-services repository routes that request. So there are two pieces to know: the `handoff_request` names `gl-reconciler` as its target, and `scripts/orchestrate.py` does the routing. The Valuation Reviewer README documents this under its "Security & handoffs" heading.